Customers of Rafael's travel chatbot complain that it sometimes stalls in the middle of a long conversation. His code, built on the Claude API, lets history pile up until a token count is crossed and only then requests a summary.

That pattern is traditional compaction, as the Claude Cookbook's "Session memory compaction" recipe (Python, `claude-sonnet-4-6`) calls it. Compaction replaces a long history with a summary. In the traditional form, one summary is generated once the token threshold is reached. It is slow because the conversation cannot continue until the summary comes back, so the user waits at the moment the context limit is hit.

To remove the stall, Rafael should look at the recipe's alternative, instant compaction. It builds the summary, called session memory, in the background using threading, so compaction is instant when it is needed.